**The detail after `·` in a credential-loading error**

In Claude Code's `Could not load AWS credentials` or `Could not load Google Cloud credentials` error, the text after the `·` separator names the specific cause. Examples include an expired SSO session, missing application default credentials reported as `Could not load the default credentials`, and a revoked sign-in reported as `invalid_grant`. The Google Cloud message below comes from a revoked sign-in:

```text
API Error: Could not load Google Cloud credentials · invalid_grant. Check or refresh your Google Cloud credentials and try again.
```